`.createStreaming()`, `.CreateStreaming()`, `.NewStreaming()`, `->createStream()` and `.create_stream()` are the Claude Messages API streaming calls in the five Anthropic SDKs that don't use the name `.stream()`. Each pairs with a message-accumulation helper, which collects the stream's events into a complete `Message`:

| SDK | Streaming call | Helper |
|---|---|---|
| Java | `.createStreaming()` | `MessageAccumulator` |
| C# | `.CreateStreaming()` | `.Aggregate()` |
| Go | `.NewStreaming()` | `message.Accumulate()` |
| PHP | `->createStream()` | `MessageAccumulator` |
| Rust | `.create_stream()` | `.accumulate()` |